The Claude Tag Attach Bundle endpoint, a beta endpoint of the Claude API that attaches a Bundle to a Slack channel or workspace, lists four error codes that all use HTTP status 403: `api_key_scope_missing`, `claude_tag_writes_not_enabled`, `compliance_configuration_restricted` and `organization_level_scoped_api_key_required`. Each one is the value of `error.details.error_code` in the response body. The endpoint can also return the general HTTP errors, as any method can.